**Q: I pulled a host off our MCP tunnel at the start of a certificate option change to make room. When does it come back, and from which install?**

Add it back once the second install has passed the setup page's tool call test, and use the second install as its first host. In the Claude Enterprise procedure, this step comes after the first install has been removed.

It covers hosts removed for either of two reasons. One is capacity: you removed an added host to keep all installs at three tunnel clients (pods and hosts) or fewer. The other is early removal: you removed the first install's added hosts so that the first install could come out before the second was set up.